A contractor named Tomás has copied a pipeline job that runs Claude through his client's Google Cloud project. The job refers to several values he has never defined, and he wants the full list so he can ask the client's cloud administrator once.

He is setting up Claude Code for GitLab CI/CD (in beta, maintained by GitLab) on Google Cloud's Agent Platform with Workload Identity Federation. That job requires four CI/CD variables:

* `GCP_WORKLOAD_IDENTITY_PROVIDER`: the provider resource name, leaving off the `//iam.googleapis.com/` prefix
* `GCP_SERVICE_ACCOUNT`: the email address of the service account
* `GCP_PROJECT_ID`: the ID of the Google Cloud project
* `CLOUD_ML_REGION`: the Agent Platform region, for example `us-east5`

Tomás sends those four names to the administrator. Project variables are added in GitLab under **Settings** → **CI/CD** → **Variables**.